**Q: Self-hosted Claude Managed Agents server, per-session production container. Work secret goes in `ANTHROPIC_WORK_SECRET`?**

Use a file instead of that variable. The work item's secret is the credential that your server accepts for one session only. Write it to a file that only the container's user can read, then set `ANTHROPIC_WORK_SECRET_FILE` to the path of that file.

One way to get it there is through standard input:

1. The code that launches the container pipes the secret to the container's stdin.
2. The container writes what it received to the restricted file.
3. The container then starts the worker, `ant beta:worker run`, with `ANTHROPIC_WORK_SECRET_FILE` pointing at the file.

Wherever your spawn setup would set `ANTHROPIC_WORK_SECRET`, substitute this file-based arrangement.